Scaling challenges came up when a playable-ad maker moved Claude into its production system, and the Anthropic and Amazon Bedrock teams helped sort them out by supporting the operational side. The company was Sett, which Anthropic's case study classifies under the software industry, small company size and the EMEA location, building on the Claude Platform with AWS as its partner.